`standardwebhooks.WebhookVerificationError` is the exception to catch in Python when `client.beta.webhooks.unwrap()` rejects a Claude Managed Agents (beta) webhook for an invalid signature or a stale payload. Install the extra with `pip install "anthropic[webhooks]"`, and set `ANTHROPIC_WEBHOOK_SIGNING_KEY` to the endpoint's `whsec_` secret, which `anthropic.Anthropic()` reads from the environment. This Flask handler responds with 400 on failure:

```python
from flask import Flask, request
import anthropic
import standardwebhooks

client = anthropic.Anthropic()
app = Flask(__name__)


@app.route("/webhook", methods=["POST"])
def webhook():
    try:
        event = client.beta.webhooks.unwrap(
            request.get_data(as_text=True),
            headers=dict(request.headers),
        )
    except standardwebhooks.WebhookVerificationError:
        return "invalid signature", 400

    print(event.data.type, event.data.id)
    return "", 200
```